**How many `removed` blocks for one Claude Tag channel with two Bundles attached?**

Both are attached through Terraform, and I want everything to stay in place.

Three: one for the channel and one for each `anthropic_beta_claude_tag_bundle_target` resource. That resource attaches a Claude Tag Bundle, and destroying it detaches the Bundle. The channel's own `removed` block doesn't cover it. Replace each attachment's resource block with a block like this, using its own address in `from`:

```hcl
removed {
  from = anthropic_beta_claude_tag_bundle_target.incidents_first

  lifecycle {
    destroy = false
  }
}
```

Run `terraform apply` once all three blocks are written. These resources call the Claude Tag API, which is in beta and available to Claude Enterprise organizations only.